YMCA South Australia faced a challenge of scale before it adopted Claude, according to the Claude case study about the nonprofit. Each site generates its own membership, attendance, financial and program data. With multiple databases and thousands of records, comparing performance across sites took manual effort, so it was not happening as often or as deeply as the organization needed. The organization also had limited capacity to produce a high volume of communications, operational documentation, tender submissions and stakeholder reports.